**Skipped fallback models on a message thread**

A fallback model gets skipped, with no error, when the Claude API can't rebuild a message thread's stored conversation for it. Message threads are the beta feature that keeps a conversation on the server. The API might skip Claude Opus 5.5 on a Claude Opus 5.6 thread, for example, or Claude Sonnet 5.5 on a Claude Sonnet 5.6 thread. Should the requested model refuse with no fallback model remaining, you receive that refusal. Falling back to a skipped model requires sending the full conversation without a thread.